Before she signs off on a company-wide AI deployment, a chief operating officer at a publishing house asks four questions: who gets access, what it will cost, how usage can be watched, and what the tool can be hooked up to. The enterprise features for deploying Claude Cowork, which Anthropic presents in its on-demand webinar "Deploying Claude Cowork across the Enterprise — with PayPal," line up with those questions. Role-based access controls scope who gets what by group. Group-level spend caps are there for predictable costs. Usage analytics and OpenTelemetry support cover monitoring. Granular admin controls over connectors and tools address the last question. The webinar describes these as new enterprise features and walks through them for the people who own the rollout.